**Rating from 1 to 5 with `minimum` and `maximum`: why the error?**

*It's valid JSON Schema, so I assumed Claude would honor it. I also set `minItems` to 3 on a list of reasons.*

Both parts trip the limits of Claude structured outputs. Numerical constraints such as `minimum`, `maximum`, and `multipleOf` return a 400 error. For arrays, the only supported constraint is `minItems` with a value of 0 or 1, so 3 fails as well.

For the rating, an `enum` of numbers is supported:

```json
{ "type": "integer", "enum": [1, 2, 3, 4, 5] }
```

Alternatively, most SDK helpers can transform a schema that uses unsupported constraints. Some rules differ on Claude 5.5 and earlier models.